A business school student is comparing how companies explain their reasons for adopting AI, and she wants a statement of purpose in a company's own words. Anthropic's customer story about the neobank bunq includes one from bunq's Machine Learning Engineering Lead: "From the very beginning, our goal with AI has been simple: make life easy for our users." The lead then explained how bunq pursues that goal across a large user base: "To do that at scale, we built agentic workflows where AI works hand-in-hand with code to solve problems." For her comparison, the student can record both the aim, making life easy for users, and the method, agentic workflows that pair AI with code.